**Q: Claude Code finished a feature in my Git worktree. I figured worktrees need some special export step to get the code into main. What do I do?**

No special step is involved. A Git worktree is a full copy of your project in a separate directory, and it corresponds to its own branch. Once the Claude Code instance working there finishes its feature, commit the work and merge that branch back into your main branch, just as you would merge any normal Git branch.

With two worktrees, say `feature_a` and `feature_b`, each gets its commit and each is merged into main. You can also hand the merge to Claude Code, which can resolve merge conflicts automatically.